**`event.event.id` or `event.event_id`?**

*These two attribute names keep tripping me up in my Python preview loop for Claude Managed Agents. Which goes where when I call `accumulate_managed_agents_event`?*

It depends on the event type. With beta event deltas, `event_start` announces the upcoming event and nests its ID at `event.event.id`. Each `event_delta` names the event it extends in `event.event_id`. Pass `None` as the previous snapshot on the start, pass the stored snapshot on deltas, and save a result only when it isn't `None`:

```python
match event.type:
    case "event_start":
        snapshot = accumulate_managed_agents_event(None, event)
        if snapshot is not None:
            previews[event.event.id] = snapshot
    case "event_delta":
        preview = accumulate_managed_agents_event(
            previews.get(event.event_id), event
        )
        if preview is not None:
            previews[event.event_id] = preview
            text = "".join(block.text for block in preview.content)
```

Here `previews` is your dictionary keyed by event ID, and `text` is the running text to display.